The project files for the Makers Station at Code w/ Claude 2026 are downloaded from a GitHub repo. The download holds three kinds of content: the full suite of pre-made projects for the M5Stack Cardputer, the dependencies, and the Claude Code skill. A full README in the same repo gives the step-by-step details. Downloading these files is the first of the five steps in the Makers Station instructions.